**Bullets that collapse into one line**

Line breaks inside a paragraph are collapsed when `differentiation.json` is rendered to Word, which means items typed with • or - in a `text` string end up merged on a single line. To avoid that result, Anthropic's `k12-lesson-differentiation` skill tells Claude to keep those characters out of text strings on the Word path and to supply the items through the `items[]` array of a `list` block.